Several scientists have emailed Ruth, who manages her research institute's Claude organization, asking for a way to look up drug targets and their disease evidence from inside Claude. She is the Organization Owner and wants to make it available to the team.

What they are asking for is the Open Targets connector, which gives Claude access to the Open Targets Platform for identifying and prioritizing therapeutic drug targets. On Claude Team and Enterprise plans, an Organization Owner sets it up in four steps:

1. Navigate to Admin settings > Connectors.
2. Click "Browse connectors".
3. Click "Open Targets".
4. Click "Add to your team".

Ruth should note that this path runs through Admin settings. It differs from the route for individual Claude users, who go to Settings > Connectors, find "Open Targets" and click "Connect".